**MCP call succeeded in my Claude Code plugin command. What do I show the user?**

Show the relevant data in a readable form, along with a confirmation. The tool-usage guide in the mcp-integration skill of Anthropic's plugin-dev toolkit lists four things for a command to do after a successful call to an MCP (Model Context Protocol) tool. The command extracts the relevant data from the response, formats it for display, provides a confirmation message, and includes relevant links or IDs. Written as command instructions, the guide's version reads:

```markdown
Steps:
1. Call MCP tool
2. On success:
   - Extract relevant data from response
   - Format for user display
   - Provide confirmation message
   - Include relevant links or IDs
```